**Choosing the right pick-list type**

Mei is writing a server for a pizza shop. Customers choose exactly one crust but any number of toppings, and she needs to know which schema type matches each list.

Fixed choices in a Model Context Protocol (MCP) form-mode `elicitation/create` request, a server's request for non-sensitive user input through a client form, are described by `EnumSchema`. In specification 2026-07-28 it is one of three types: `SingleSelectEnumSchema`, `MultiSelectEnumSchema` or `LegacyTitledEnumSchema`. The first two split again. `SingleSelectEnumSchema` is either `UntitledSingleSelectEnumSchema` or `TitledSingleSelectEnumSchema`, and `MultiSelectEnumSchema` is either `UntitledMultiSelectEnumSchema` or `TitledMultiSelectEnumSchema`. The titled versions give each option a display title.

Mei uses a single-select type for the crust and a multi-select type for the toppings, picking the titled versions to show friendly labels. She avoids `LegacyTitledEnumSchema`, which will be removed in a future version in favor of `TitledSingleSelectEnumSchema`.